**Where to go in Settings to connect a local tool**

To let Claude work with something on the computer, such as local files or a desktop application, a user opens Claude Desktop, goes to Settings, selects Desktop app, and chooses "Manage" next to Extensions. Anyone with the older Settings layout goes to Settings → Extensions instead. Either route installs a desktop extension, which is usable only in Claude Desktop and Claude Code.